A direction like "the box on the right" depends entirely on where something sits on the page. To keep meaning in the words, a worksheet should instead refer to the element by its name, for example "the Evidence column." That contrast is the example given in the accessibility rule that Claude follows when writing tiered lesson documents with the `k12-lesson-differentiation` skill, found in Anthropic's `anthropics/k12-teacher-skills` GitHub repository.